**Relaying a support handoff from the WebView to Android**

A support handoff shows up in the WebView as a window event called `support_handoff`, and the Android app needs a relay to receive it. The Zoom plugin's Android virtual-agent example, in Anthropic's knowledge-work-plugins repository, listens for that event and forwards `e.detail`, serialized to JSON, to `AndroidHandoff.handleHandoff`:

```javascript
window.addEventListener('support_handoff', (e) => {
    AndroidHandoff.handleHandoff(JSON.stringify(e.detail));
});
```

Kotlin places this listener in a `javascript:` string named `js` and injects it with one call:

```kotlin
webView.loadUrl(js)
```

The private function that performs the injection is named `injectHandoffFunction()`.